Chemists using a lab notebook assistant ask a question, run a twenty-minute reaction step, and come back. Each time, the long conversation is processed from scratch, and the developer has started hunting for a "permanent" storage mode.

Claude prompt caching has no such type: `ephemeral` is the only supported one. An entry lives 5 minutes unless the 1-hour duration is set, so a twenty-minute gap outlasts the default. The 1-hour duration fits this rhythm. This Python request on the Messages API uses the 5-minute default:

```python
client = anthropic.Anthropic()

response = client.messages.create(
    model="claude-opus-5-6",
    max_tokens=1024,
    cache_control={"type": "ephemeral"},
    system="You help chemists follow lab protocols.",
    messages=[{"role": "user", "content": "What comes after the wash step?"}],
)
```

The top-level `cache_control` field turns on automatic caching, which places the breakpoint on the last cacheable block. A real prompt needs at least 512 tokens on Claude Opus 5.6 to be cached.